What happens to an embedding value of exactly zero when Voyage AI reduces it to one bit? It becomes a binary zero, as negatives do, since only positive values become a binary one. Eight resulting bits are read with the leftmost as most significant, so 0, 1, 0, 0, 1, 1, 0, 1 equals 77. A supported model returns that unsigned 77 under `output_dtype="ubinary"`. Subtracting 128 by the offset binary method gives the signed -51 returned under `output_dtype="binary"`.